# Worked example: cheaper codebase exploration in Claude Code

Priya runs Claude Code on a Claude subscription, with Fable as her conversation's model. When she asks where retry logic lives in a repository, Claude delegates to Explore, the built-in subagent for searching and understanding code without making changes. Explore has Bash and MCP tools but no Edit, Write, or NotebookEdit, and it keeps search results out of her main context. Claude also sets a thoroughness level on each call: quick for a targeted lookup, medium for balanced exploration, or very thorough for comprehensive analysis.

**Which model is searching?** Explore normally uses the parent conversation's model, but a Fable parent is a special case. With a Claude subscription, an Anthropic Console account, or an LLM gateway reached through `ANTHROPIC_BASE_URL`, Explore runs on the Opus model that the `opus` alias resolves to. That is Priya's situation. On Amazon Bedrock, Google Cloud's Agent Platform, Microsoft Foundry, Claude Platform on AWS, or a Claude apps gateway, Explore would stay on Fable.

**Lowering the cost.** A user or project subagent named `Explore` overrides the built-in one and keeps its own `model` field. Priya saves this Markdown file in `~/.claude/agents/`, which makes it a user subagent:

```markdown
---
name: Explore
description: Searches and analyzes the codebase without changing files.
tools: Read, Grep, Glob
model: haiku
---

Find the relevant files and code, then return a short summary.
```

Exploration now runs on the lower-cost Haiku model.

**An exception.** On a self-hosted runner started with `--trust-workspace false`, Claude Code v2.1.349 and later ignore a project subagent that has a built-in name, so a project-level `Explore` has no effect there.